Both Bundle attachment requests in the Claude Tag API, attach and detach, leave the Slack channel's or workspace's settings unchanged. They also share the same on-call restrictions. Each returns `400` when the Bundle is the on-call Bundle, and each returns `400` when an on-call setup manages the channel or workspace. The API is in beta and open to Claude Enterprise organizations only.